Four places can hold a way around a Claude Tag block on a host: any Bundle's allow entries (watch for `*` and `*.example.com`), any Bundle's credentials, each channel's own Bundle, and each channel's environment. The third item requires opening claude.ai, since it is unreadable programmatically. A read-only entry adds a further gap, because it may have its own priority that shifts its place in the order of precedence without appearing in responses. Both limits belong to the Claude Tag API, in beta for Claude Enterprise organizations.